`CMA_GIT__REPOSITORY_SKILLS`, the variable for `git.repository_skills`, is `true` by default on a self-hosted Claude Managed Agents server. In that state the server tells a session's agent to look for skills in the `.claude/skills` directory of the session's repositories. A value of `false` removes that prompt and nothing more: an agent that lists the repository's files can still come across a skill and follow it. Since agents can follow those skills, anyone able to commit to the directory can instruct the agent.